**Q: I'm new to Claude for Financial Advisors. A colleague said `/pre-meeting` still asks me to confirm the client even when one CRM match is clearly the best. True?**

True. The skill's disambiguation rule tells Claude to query the CRM (for example Salesforce, Redtail or Wealthbox) by name and confirm identity before pulling anything, and never to proceed on a name match alone. Common names return coincidental matches, and the skill calls pulling the wrong client's data into a prep doc a privacy incident.

When several contacts match, Claude shows each candidate's name, masked email and account, and asks which household is yours. A clearly better match, such as an exact email match or the most recent activity, is pre-selected as the default, but you still have to confirm it.